**Pointing an MCP cancellation at the right request**

Only a request that the client has already issued can be the target of a cancellation in the Model Context Protocol (MCP), version 2026-07-28. The notification identifies that target by repeating the request's ID, and matching an earlier client request is a MUST-level requirement. If the client sent a JSON-RPC request with the ID `"123"` and no longer needs the result, it sends `notifications/cancelled` with that same value. The field that holds it is `requestId`.

```json
{
  "jsonrpc": "2.0",
  "method": "notifications/cancelled",
  "params": {
    "requestId": "123"
  }
}
```